**Q: I'm new to the Aqua plugin and all I have is a rough idea for an app. There are several pieces with "aqua" in the name, so which one is the front door?**

That would be the one named simply `aqua`. In the Aqua plugin, listed in the Claude plugin marketplace, `aqua` is the entry point and router for the staged project workflow known as AQUA (AI-powered Quality & Unified Application Engineering). Its description says to use it when the user says "aqua" or wants to start a new project from an idea, among other cases. Your situation matches the second of those. The other listed components, such as `aqua-discover` and `aqua-deploy`, each cover a particular stage of the workflow.